Claude Tag Bundles are named sets of access, such as connectors and repositories, that can be attached to Slack channels and workspaces. Which Bundles apply in a channel changes when that channel is shared with another workspace. An audit through the Claude Tag API, which is in beta and available to Claude Enterprise organizations only, has to take sharing into account when it matches Bundle targets to channels.